**Q: My understanding is that changing the Telegram plugin's access policy applies right away, but swapping the bot token needs a restart. Do I have that straight?**

You do. The server for the Telegram plugin in Anthropic's claude-plugins-official repository reads `.env`, the file holding `TELEGRAM_BOT_TOKEN`, only once, at boot. A changed token therefore takes effect after a session restart or after running `/reload-plugins`. The `/telegram:configure` skill tells Claude to mention this after it saves a token.

The access policy file is handled differently. The server re-reads `access.json` on every inbound message, so policy changes made through `/telegram:access`, such as `/telegram:access policy allowlist`, take effect immediately and need no restart.